A local-history archive is digitizing old newsletters. Its developer wants the text from a scanned PDF, and his current script encodes the file in a separate step and splices the long result into the request.

The `ant` CLI can send the PDF to the Claude Messages API in one command. Inside the structured `--message` value, a file reference, which is a quoted path beginning with `@`, fills the `data` field of a `document` block:

```bash
ant messages create \
  --model claude-opus-5-6 \
  --max-tokens 1024 \
  --message '{role: user, content: [
    {type: document, source: {type: base64, media_type: application/pdf, data: "@./scan.pdf"}},
    {type: text, text: "Extract the text from this scanned document."}
  ]}'
```

The CLI reads `scan.pdf` and, because it encodes binary files as base64 by itself, the manual step goes away. The `text` block carries the instruction for `claude-opus-5-6`.